The Workload Identity Federation token exchange, which swaps a workload's JWT for a Claude API access token, scopes that token to one workspace. When the federation rule is enabled for a single workspace, that workspace is used. When the rule is enabled for all workspaces or for more than one, the request must set `workspace_id` to one of them, or the exchange fails. The exchange also fails if the rule's service account is not a member of the token's workspace.